**I've worked with the native Zoom Meeting SDK for a while. Now that I'm on Unreal, I suspect the wrapper methods don't always match what I know from native. Is that a real concern?**

It is. The Unreal lifecycle workflow document in the Zoom plugin for Claude, a partner-built plugin in Anthropic's knowledge-work-plugins GitHub repository, names it as a wrapper-specific risk: "Some wrapper methods are modified or newly introduced vs native SDK method behavior." Two cases are covered by that warning. Certain methods in the Unreal wrappers have been changed relative to the native SDK, and others are new additions. The warning applies to some methods, not all of them, so check a wrapper method's behavior instead of assuming it mirrors the native one.